**How do I control which links Claude's web fetch tool is allowed to open? I'm new to the Messages API and don't know where the URLs even come from.**

Use the optional `url_sources` object on the web fetch tool that you declare in `tools` for `POST /v1/messages`. It decides which sources contribute to the set of URLs the tool may fetch, and it has three fields: `user_input` for URLs in user messages, `client_tool_results` for results of client tools, and `server_tool_results` for results of server tools. If you leave `url_sources` out, every source contributes. This declaration keeps links from user messages and shuts off both kinds of tool results:

```json
{
  "type": "web_fetch_20260318",
  "name": "web_fetch",
  "url_sources": {
    "user_input": {"type": "all"},
    "client_tool_results": {"type": "none"},
    "server_tool_results": {"type": "none"}
  }
}
```